A C# developer building a chat UI on the Messages API needs several things together: SDK installation and quick-start steps, error handling, common patterns, and a way to display streamed output incrementally. Adding function calling calls for concepts and examples, with the beta tool runner in languages that have it. Choosing a model depends on current IDs, pricing, and context window sizes. All of this, along with advice on common pitfalls, is bundled in the `claude-api` Agent Skill.